# Design note: which settings control tracing and redaction in Claude Desktop on 3P

Two sets of configuration affect the OpenTelemetry export of Claude Desktop on third-party (3P): the app's own keys, such as `otlpEndpoint`, and Claude Code's settings on the device. Tracing and response redaction are controlled from opposite sides.

**Tracing belongs to the app's keys.** Traces are in beta and stay out of the export unless `otlpTracesEnabled` is `true`. Turned on, the key makes chats, tasks, and Code sessions record one trace per user interaction. Model requests and tool executions become spans, and events raised inside a span get its `trace_id` and `span_id`. Starting with Claude Desktop 1.52386.0, nothing in Claude Code's settings can override the key while `otlpEndpoint` is set. Enabling tracing there, even through managed settings, produces no traces if `otlpTracesEnabled` is absent or `false`.

**Redaction starts in Claude Code's managed settings.** To export what users type without the text of model responses, an administrator sets `OTEL_LOG_ASSISTANT_RESPONSES` to `0` inside the `env` block of those settings. The app side needs one matching decision: `otlpContentCapture`, the list of exported content categories, must omit `rawApiBodies`. The minimum version is Claude Desktop 2.37337.1. The `assistant_response` events are still delivered, with `<REDACTED>` standing in for their text. Other text from Claude, such as tool inputs captured under `toolDetails`, is outside the variable's reach.

**Placement needs care.** The variable goes into whichever Claude Code managed settings have the highest priority on the device, and not into a per-user Windows registry policy. Introducing managed settings also carries a risk, because they can take the place of Claude Desktop's policy, sandbox included. The documented procedure for adding a key to Claude Code managed settings is the one to follow.